Insight Timer is an entry in the Claude marketplace, found on claude.com under the marketplace's plugins pages. Its category there is "Emotional health & sleep." The entry carries an "Add to Claude" button, which lets a person add Insight Timer to Claude. Once it is added, Claude can surface tracks, teachers, or talks from Insight Timer when asked for meditation or sleep content.